**Q: I'm new to Claude Cowork. How do I give it my interview files so it can write up findings?**

Use a working folder. Drag the raw transcripts, your discussion guide and the participant roster into one folder on your machine, then give Claude access to that folder in the Claude desktop app. A study folder might look like this:

```
Research / Onboarding-Study-Q2
  P01-transcript.txt
  P02-transcript.txt
  discussion-guide.pdf
```

The folder is used in both directions: Claude reads the material from it, and it writes the themed findings doc back to the same place. Because the folder supplies the context, every transcript gets read and the synthesis doesn't depend on memory.